A person who already uses Claude for free and wants the paid Max plan can make the change from the account they have. Once logged in, they choose "Upgrade to Max" and decide between the plan's two usage tiers, 5x and 20x. Two steps remain after that: providing payment information and confirming the new Claude Max subscription.